**A status badge that goes stale after you interrupt**

If your interface flips a workflow run's badge only on pause and resume events, it can show the wrong state once the session has been interrupted. In Claude Managed Agents (beta), where a workflow run executes a multi-agent program that the agent wrote, neither `workflow_run.status_idle` nor `workflow_run.status_running` is certain to be sent around an interrupt. Waiting for the agent's summary is also unsafe, because its turn after the run's end might be skipped. Read the ended event's `result` yourself, or prompt the agent with a `user.message`.